**Step 4: Store every object as `v1beta1`**

Step 4 of the self-hosted Claude Managed Agents move to Agent Sandbox `v1beta1` on GKE runs a loop that covers the whole cluster and applies an empty patch to each object of four types. Fix the cause of any refused patch, and repeat the loop until every line ends in `patched (no change)`.

```bash
for type in sandboxes.agents.x-k8s.io sandboxclaims.extensions.agents.x-k8s.io \
  sandboxtemplates.extensions.agents.x-k8s.io \
  sandboxwarmpools.extensions.agents.x-k8s.io; do
  kubectl get "$type" -A \
    -o jsonpath='{range .items[*]}{.metadata.namespace} {.metadata.name}{"\n"}{end}' |
    while read -r namespace name; do
      kubectl -n "$namespace" patch "$type" "$name" --type=merge -p '{}'
    done
done
```